Staff at a design firm open their assistant's template menu and see entries like `code_review`, which mean little to people who don't program. Farid, who maintains the Model Context Protocol (MCP) server behind it, considered renaming the identifiers to friendlier phrases.

He doesn't need to. In MCP specification 2026-07-28, a `Prompt` (a prompt or prompt template the server offers) separates the two roles. The `name` field is intended for programmatic or logical use. The optional `title` field is meant for UI and end-user contexts, worded to be understood even by people unfamiliar with domain-specific terminology.

```json
{
  "name": "code_review",
  "title": "Request Code Review"
}
```

The menu showed raw identifiers because a prompt's `name` should be used for display when no `title` is provided. Farid keeps each `name` as it is and adds a `title`.